Pull requests from Sam's sessions arrive with inconsistent indentation. His project instructions say "format code nicely", and a second instruction file that also loads gives different formatting advice.

Two problems overlap in his Claude Code setup, and both concern CLAUDE.md, the files of persistent instructions that Claude reads. The first is vagueness. Claude follows specific instructions more consistently, so "Use 2-space indentation" works better than "format code nicely." The second is conflict. When two CLAUDE.md files give different guidance for the same behavior, Claude may pick one arbitrarily. Sam should replace the vague line with the concrete rule, then look through his CLAUDE.md files for competing formatting statements and make them agree. The `/memory` command lists those files and opens them for editing.